**Is telling Claude Fable 5.2 to "act more freely" enough to stop it from asking for approval so often?**

That instruction is too vague. Name the routine steps that Claude Fable 5.2 can take on its own, so it knows which actions need no approval.

Review your validation steps too. A stopping condition such as "stop and review at the first error" can block autonomous work. Delete the stopping conditions you don't need, and narrow those that are broader than necessary.

While you loosen these rules, retain your own confirmation step for actions that are risky or irreversible. The goal is to cut unnecessary approval requests on routine work, and that confirmation step stays in place.